On Monday morning, a bike shop's repair-booking assistant stops working. New conversations won't start, and the ones already open take no further turns. Nobody edited the assistant, but over the weekend an admin narrowed the regions that the workspace permits.

This is the intended behavior of Claude Managed Agents (beta). The assistant is an agent whose `model` object pins `inference_geo`. Once the workspace's `allowed_inference_geos` list stops allowing that pin, no new session can be created from the agent, and running sessions refuse more turns. A pin that was valid on the day it was set gets no exemption, because workspaces depend on these checks for compliance and data residency.

To change the pin, the developer updates the agent's `model` object. If `"us"` is on the list, the Python SDK call is:

```python
client.beta.agents.update(
    agent.id,
    version=agent.version,
    model={"id": "claude-opus-5-6", "inference_geo": "us"},
)
```